**Q: I teach first grade, no IM. What rules shape the story problems Claude for Teachers writes for my lessons?**

For K–2 math lessons where Illustrative Mathematics (IM) is not confirmed, the `k12-lesson-plan-creation` skill follows an approach it labels CGI. The Explore phase must include at least one start-unknown problem and one change-unknown problem. For add/subtract story-problem standards, the set spans all four situation types: add-to, take-from, put-together/take-apart, and compare. The exit ticket must target start-unknown or change-unknown. No strategy is modeled before students make their own attempt. The visual model students use, such as a tape diagram, number bond or drawing, has to appear in the materials themselves, on the worksheet or anchor chart, and not as an offer to supply it.